**Two things to have a customer check after a 402**

A customer-billed Claude API request can be refused with HTTP 402 when the customer's account holds nothing that can pay for it. You can't tell from the response whether the trouble is a lack of credit or a spend limit that was reached, so ask the customer to look at both. In Linked billing, a Claude Platform OAuth feature now in beta, this ambiguous refusal is listed under `linked_organization_spend_limit_reached`.